An accounts payable specialist at a hospitality company gets an email from a supplier asking about one particular payment, and an hour later a colleague asks what the firm's treasury rules say. She would like Claude to help with both lookups and wants to know whether the connection to their treasury platform, Atlar, reaches that level of detail. The Atlar connector for Claude includes tools named for these subjects. For individual records there are `get_payment_details` and `get_transaction_details`. For accounts there are `search_accounts` and `get_account_groups`. For policies there is `get_treasury_policies`. The listing in the Claude marketplace says the connector lets Claude query live Atlar data, and it names bank accounts, transactions, payments and treasury policies among its examples.